"The Founder's Playbook: Building an AI-Native Startup," a guide from Anthropic, gives the Launch stage an exit condition with three elements. First, growth is repeatable and channel-driven. Second, the product can handle production workloads. Third, operations run without founder bottlenecks. The Launch stage is the phase in which, by the guide's account, a business proves that it deserves to grow.